**Are Agent Skills an Opus-only thing?** *We mix Opus, Sonnet, and Haiku across services on the Claude API, and I'd heard Skills were limited to one family.*

All three families have supported models. For Agent Skills through the API, the IDs are:

- **Opus:** `claude-opus-5-6`, `claude-opus-5-5`, `claude-opus-5`, `claude-opus-4-8`, `claude-opus-4-7`, `claude-opus-4-6`, `claude-opus-4-5-20251101`
- **Sonnet:** `claude-sonnet-5-6`, `claude-sonnet-5-5`, `claude-sonnet-5`, `claude-sonnet-4-6`
- **Haiku:** `claude-haiku-5-5`, `claude-haiku-4-5-20251001`

Match each service's model ID against that list exactly, noting that two IDs carry date suffixes. Several Fable and Mythos models are supported as well. Every one of these requests still needs the code execution tool in `tools`, since Skills run in its environment.